For an open-source date-parsing library, the maintainer needs an agent that adds test files and runs them. Its work lives entirely in the repository, so searching or fetching web pages has no place in the job. Naming each permitted tool would be the long way round. Claude Managed Agents (beta) allows a deny-list on `agent_toolset_20260401`: enable the whole toolset by default and turn off the two web tools by name. With the Python SDK:

```python
test_writer = client.beta.agents.create(
    name="Test writer",
    description="Writes and runs tests. Give it the module path, the behavior to pin down, and the test command.",
    model="claude-sonnet-5-6",
    system="Write focused tests, run them, and report pass/fail.",
    tools=[{"type": "agent_toolset_20260401",
            "default_config": {"enabled": True, "permission_policy": {"type": "auto"}},
            "configs": [{"name": n, "enabled": False} for n in ("web_fetch", "web_search")]}],
)
```

The agent keeps the full toolset except `web_fetch` and `web_search`.